An e-learning platform serves all of its customers from a few shared workspaces on Claude Platform, and its organization has Legacy ZDR, where ZDR stands for zero data retention. The team plans to accept the new terms on Monday and sort customers into workspaces later in the month.

That order has a catch. With Legacy ZDR, accepting the Platform Zero Data Retention terms in Anthropic's Verification Portal itself turns on access with ZDR to the models that the terms cover. The access reaches every workspace without 30-day retention in the organizations that serve end customers, meaning the platform's own customers.

On covered models, only eligible business customers may be offered ZDR, and ineligible customers' requests get standard retention. A shared workspace without 30-day retention mixes both groups. The team should therefore review how to separate eligible traffic before an admin accepts.